# Decision Guide: Chat, Claude Code or Claude Cowork?

Anthropic's Claude Cowork product guide, dated June 5, 2026, contains a product matrix for working out when to use which tool. The matrix assigns each of three tools to one type of work.

| Type of work | Tool |
|---|---|
| Conversational drafting | Chat |
| Coding | Claude Code |
| Cross-app knowledge work | Claude Cowork |

**Is the task conversational drafting?** Use chat. Keep in mind Anthropic's general observation about conversational tools, a category that it says covers most AI tools: the user asks a question and gets an answer, but converting that answer into a deck, a doc, a spreadsheet or an email is still done by hand.

**Is the task coding?** The matrix points to Claude Code.

**Is it knowledge work that crosses apps?** This is the case for Claude Cowork, Anthropic's knowledge work agent. It runs in the Claude desktop app, reads and writes local files, and works across connected apps, with Slack and Google Drive as Anthropic's examples. A task that draws on a Slack conversation, a document in Google Drive and a file on the user's computer fits this description.

**What else comes with Claude Cowork?** The product guide lists core capabilities that are worth comparing against the needs of a task. They include local file access, subagents, long-running work and scheduled tasks. A knowledge work job that depends on local files, takes a long time or has to run on a schedule lines up with items on that list.